**Q: I assumed Gamma, the presentation startup, was founded in 2023 as a generative AI company. Is that right?**

No, Gamma is older than that. Jon Noronha, Grant Lee and James Fox founded it in 2020 to help invent a new way for people to share ideas. Anthropic's customer story on Gamma says the three co-founders initially focused on improving the traditional presentation format, which hadn't changed much since PowerPoint introduced the concept of 16x9 slides in the 1980s. Those early explorations were fruitful, but they didn't feel compelling enough. March 2023 is when Gamma launched the app that went viral, after generative AI had changed the team's direction in 2022.